An uppercase letter, an underscore, a 65th character, an XML tag, or the reserved word `claude` or `anthropic` would each break the naming rules for a custom Agent Skill on Claude Platform; a value such as `budget-report-2` satisfies them. The explanatory text fails if it is blank, runs past 1,024 characters or holds XML tags. These limits apply to `name` and `description`, respectively, in the YAML frontmatter of the Skill's `SKILL.md` file.